Suppose an application on the Claude API already sends `managed-agents-2026-04-01` on its Claude Managed Agents requests. The developer appends the memory beta to that list and calls `POST /v1/memory_stores/{memory_store_id}/memories` to write a memory. The response is a 400 error, because memory store calls reject the two betas together. Memory stores are the beta feature that keeps agent memory across sessions. The fix is to swap the header on memory store calls, dropping `managed-agents-2026-04-01` and sending `agent-memory-2026-07-22` in its place.